Claude Duet, Anthropic's proactive agent for work handed off through messages, is powered by Opus 5.5. The product is a research preview, and Opus 5.5 is the model Anthropic names for it. Claude Duet takes on tasks of all sizes, continues while the user is away, and is available in Pro and Max plans in the US.